**Drafting a Klaviyo newsletter or email campaign with Claude**

For a newsletter or email campaign in Klaviyo, one skill in a Claude marketplace plugin produces a draft that goes beyond the copy. Targeting, exclusions and dynamic fallback are part of it, along with quality assurance before sending, which the listing calls "pre-send QA". The plugin is Klaviyo Skills – Automations.app, and this one of its 12 skills is `klaviyo-campaign-drafts`.